A clinic supervisor spends her evenings approving appointment reminders and reading every internal note. She would like to hand the routine items back to students.

The review-gate table in `/legal-clinic:build-guide`, a skill in the legal-clinic plugin of the anthropics/claude-for-legal repository, lets a supervising attorney configure the routine gates, which decide whether work passes through her:

- **Intake summary:** the student writes it and she reviews at case rounds, she reviews before the client sees it, or the student keeps it.
- **Internal memo:** she reviews it or the student keeps it.
- **Routine client letter** (appointment, document request, brief status): she reviews it or the student sends it directly.
- **Research-start roadmap:** the student works from it directly.

She could let students send appointment letters and review intake summaries at case rounds. Substantive or bad-news letters, draft filings and status updates to a court always stay with the supervisor.